**Q: Cognee Memory plugin for Claude Code: what comes in it?**

Seven named components ship with the Cognee Memory plugin:

- **cognee-code** indexes a repository into Cognee's code graph and queries it.
- **cognee-digest** produces a multi-day digest of your coding-agent sessions.
- **cognee-forget** removes data from Cognee memory.
- **cognee-remember** stores data permanently in the Cognee knowledge graph.
- **cognee-search** searches Cognee memory when you invoke it explicitly.
- **cognee-standup** builds a per-project status update from recorded sessions.
- **cognee-recall** retrieves relevant context from the permanent knowledge graph and an indexed repository's code graph.

The plugin's Claude marketplace listing also shows eight hooks, which run at events such as the start or end of a session.